Ship Your First Managed Agent, a workshop in Anthropic's anthropics/cwc-workshops repository, is built on a fictional incident. At 2am, three on-call pages (alerts) fire inside half an hour across three services: inventory is slow, checkout is slower and cart is throwing errors. One person is on call and does not yet know whether this is one problem or three. The participant builds the agent team that works out the answer and hands over the postmortem.